A platform engineer maintains her company's own plugin and wants employees' installed plugins to take part in one event that is normally closed to them. Claude Code's sec-default mod closes such events by continuing past the user tier, where a person's plugins sit, straight to the organization's `append` tier. Whether her plugin can undo that depends on its seat. An organization's plugin seated above sec-default in the `prepend` tier can reopen the event from its hook:

```
next.to(e, "user")
```

With that call, sec-default is a peer below her hook and is skipped. If her plugin is seated below sec-default, the same call reopens nothing, because sec-default's floor at `append` wins.